# Briefing: Presien and Claude

**The company.** Presien is a physical AI startup in the Asia Pacific region. Its own computer vision models run directly on heavy machinery at construction and mining sites, where they detect safety hazards and blind spots in real time. Building those models and the proprietary data infrastructure behind them took six years.

**The integration.** Presien used the Claude Platform to connect that infrastructure to Claude through MCP, the connection by which Claude reaches Presien's data and tools. The purpose was to extend /loop, Presien's agentic intelligence platform, which reasons over live worksite data around the clock and surfaces risks before they become incidents. The MCP server integration was built in weeks, on top of the data infrastructure Presien already had.

**Claude's role.** Mark Richards, Presien's CEO, said the company came to Claude "not as a chatbot layer sitting on top of our data, but as the reasoning engine at the heart of our intelligence platform."

**Reported results.** Anthropic's case study of Presien gives two measures of scale and effect:

- Across early deployments, critical safety events dropped by over 70% within the first three months.
- Presien achieved 24/7 autonomous monitoring across thousands of machines and millions of data points, with no manual review required.

The 70% figure carries two conditions: it describes early deployments, and it covers their first three months.